Reading what an agent reported means listing its message events for the session and extracting their text:

```sh
ant beta:sessions:events list \
  --session-id "$session" \
  --type agent.message \
  --transform 'content.#.text' \
  --format yaml
```

The `$session` value comes from an earlier `ant beta:sessions create` call, given an agent ID, an environment ID, and an `--initial-event`. Both IDs are looked up in `claude-lock.json` with `jq` expressions such as `.resources["./agents/openshell-demo.md"].id`, so any machine holding the same lockfile can do this. That is the control-plane workflow of the claude-quickstarts OpenShell demo for Claude Managed Agents.